**Q: I'm pretty new to this. I switched on streaming for Claude on Vertex AI, and the first two events both have "start" in their names. Aren't they the same thing twice?**

They mark two different beginnings. When Claude streams a response, it sends a series of events instead of one finished reply. MessageStart comes first and signals that a new message is being sent. ContentBlockStart follows and marks the start of a new block inside that message, where a block is a unit containing text, tool use, or other content. So the first event opens the message as a whole and the second opens one piece of content within it. The generated text itself arrives afterward, in ContentBlockDelta events.